Combining memory, reasoning and custom tools into agent architectures is one of three skills taught in an on-demand technical workshop listed among Anthropic's webinars. Another is keeping context across sessions while learning from past interactions, and the remaining one is helping agents break complex tasks down, plan sequences of actions and self-correct. The workshop that teaches all three is called "Building with Advanced Agent Capabilities for Claude on Vertex AI".